**What scope does a key need, and where do I create it, if I want a single Claude usage and cost report that spans every child organization?**

The key needs the `read:analytics` scope, and it has to be created at the parent organization level. Your organization also needs Centralized Management for this to apply.

With those conditions met, call the Usage and Cost Analytics API, which is in beta, using that API key. It can read usage and cost across the parent's child organizations and return them in one report. The cross-organization view is reached through the Analytics API, so build the rollup against it and not against the legacy Usage and Cost API.